Your Anthropic account team needs two messages during a long outage of an Enterprise Frontier Safeguards (EFS, beta) customer-owned Amazon S3 bucket. Send the first immediately if Anthropic has been unable to write to the bucket for more than about an hour, and send the second when the bucket is working again. Fix the bucket as quickly as you can. Restoring it doesn't finish the job, since Anthropic must then run a recovery, and that recovery may fail.